Use `tool_removal` to withdraw a tool and `tool_addition` to introduce one in the middle of a Claude API conversation without breaking preserved thinking. On models with that check, such as Claude Sonnet 5.5, the `signature` of each `thinking` block records the set of `tools`, so changing that set directly counts as an edit. The two forms are append-only, and they come with a condition: the tool's entry is left in `tools`. Merely reordering the `tools` array is not an edit at all.